# How to choose which URLs the Claude API web fetch tool may fetch

In the Claude API beta Messages endpoint (`POST /v1/messages`), the `url_sources` field of the web fetch tool `web_fetch_20250910` decides which sources add to the set of URLs that the tool may fetch. With the field omitted, every source contributes. To narrow the set, work through its three optional keys.

1. **Decide about links in user messages.** Set `user_input` to `{"type": "all"}` to make those URLs fetchable or to `{"type": "none"}` to exclude them. These are its only two choices.

2. **Pick a filter for client tools.** The key `client_tool_results` takes one of four variants. `all` lets every result contribute, `none` lets no result contribute, `only` admits just the results of the named tools, and `except` admits every result but those of the named tools.

3. **Pick a filter for server tools.** The key `server_tool_results` offers the same four variants.

4. **Name the tools.** An `only` or `except` filter needs a `tools` array, in which each entry has the form `{"type": "tool_reference", "name": "..."}`. Take the names from the request's `tools[]`, using client tool names under `client_tool_results` and server tool names under `server_tool_results`.

In this example, `find_links` stands for a client tool that the same request defines:

```json
{
  "type": "web_fetch_20250910",
  "name": "web_fetch",
  "url_sources": {
    "user_input": {"type": "none"},
    "client_tool_results": {
      "type": "only",
      "tools": [{"type": "tool_reference", "name": "find_links"}]
    },
    "server_tool_results": {"type": "none"}
  }
}
```

The results of `find_links` are the sole contributor of fetchable URLs under this definition.